# Two Ways Work Stops in Claude Managed Agents: Interrupts and Budgets Compared

An agent session can be halted by its client, which sends a `user.interrupt` event, or by the platform, which enforces a budget set when the session was created. Both leave the session idle, and they differ in most other respects.

| | Interrupt | Budget pause |
|---|---|---|
| Trigger | The client sends `user.interrupt` | A check before each model request finds that consumed list cost has reached the cap |
| Session stop reason | `end_turn` | `budget_reached` |
| Scope with several threads | Every non-archived thread, primary included, or one thread if `session_thread_id` is passed | Each thread pauses when the check catches it |
| How work continues | Send a follow-up user event | Update the budget |

The scope row matters in multiagent sessions. An interrupt without `session_thread_id` is session-wide, so a control meant to stop only one subagent must supply that thread's ID.

The last row is the other frequent surprise. After an interrupt, a new `user.message` tells the agent what to do next. After a budget pause, no event restarts anything. The session has paused and has not terminated, and an accepted budget update resumes its work automatically.

When the two mechanisms meet, the budget prevails. An interrupt that arrives while all threads are paused at the cap is accepted, then ignored. It changes nothing and never shows up in the event list.

For limiting spend, choose the budget over a loop that polls usage and interrupts the session, because the platform's gate runs before each model request. Keep interrupts for commands such as "stop" or "cancel".